**Q: My Claude research agent takes forever and burns money. Can I nudge it to wrap up faster without switching models?**

Yes, with two changes made together. Tell the agent that time matters, either in the first `user` message or in the system prompt, and show it the elapsed time on every request. On the Claude Platform, this pair is a way to make an agent finish sooner and cost less.

It is a tradeoff, because quality can drop. When Anthropic applied both changes to a single Claude Opus 5.5 agent at `medium` effort on the DRACO research benchmark, the average score was 4.1 points lower. Check the score on your own tasks before adopting the changes. The Claude Cookbook recipe "Multi-agent teams under latency pressure and budgets" has working code that applies both to a team of agents.